`speed: "fast"` requests fast mode from Claude Fable 5.2 on the Claude API, Claude Models on Google Cloud (Anthropic managed) and Claude Models on Google Cloud (Google managed), where Google Cloud sets the prices. Claude in Microsoft Foundry doesn't use the setting: for deployments hosted on Anthropic, send requests to a `claude-fable-5-2-fast` deployment and leave `speed` out. Remove `speed: "fast"` in Claude Managed Agents and on any platform or hosting option where fast mode isn't listed for the target model.